1Password for Claude (beta, paid plans, Claude Desktop on macOS with Claude in Chrome) changes what happens when Claude arrives at a login page in the middle of a task. Rather than asking the user to type the credential, Claude requests it from 1Password. A single 1Password prompt then displays exactly which vault item is being requested, and the user approves it, swaps in another login, or denies it, confirming the choice with biometrics.